**Should my Go handler defend against half-written tool calls from a `max_tokens` cutoff?**

*I use the tool runner with a file-writing tool, and a truncated call worries me.*

The runner covers that case before your handler is involved. When the `max_tokens` limit (the `MaxTokens` field in `BetaMessageNewParams`) cuts off a tool call, the tool runner in Anthropic's Go SDK does not execute it. Your file-writing function isn't invoked for the truncated call.

This behavior belongs to `BetaToolRunner`, the beta helper created with `client.Beta.Messages.NewToolRunner`. In a manual loop, where you execute tools yourself, checking the response's `StopReason` is part of your own code. If you want to look at what came back during a run, step the runner with `NextMessage()` or `All()` and read each message.